**One gateway pod still shows `Terminating` after my upgrade with the corrected tunnel domain. OK to restart now?**

Not yet. On a Helm install of a Claude Enterprise MCP tunnel with a setup-issued server certificate, three conditions come before the restart: setup has passed, any rollout has ended, and this listing has no `Terminating` pod:

```bash
kubectl -n mcp-tunnel get pods -l app.kubernetes.io/component=gateway
```

Once all three hold, restart the deployment:

```bash
kubectl -n mcp-tunnel rollout restart deployment/mcp-tunnel
```

The restart is a required step of a domain or ID correction, because the upgrade doesn't always replace the pods. Both commands assume the install name `mcp-tunnel`, so swap in your own name if the install uses a different one.